**Already using Playwright. Can TinyFish just give me a browser to drive myself?**

It can. When you want direct control, the TinyFish plugin for Claude can open a headless cloud browser session, meaning a browser that runs in the cloud without a visible window. The session comes with CDP access for Playwright, Puppeteer, or Selenium, so any of those three tools can be used with it. TinyFish's Claude marketplace listing offers this option alongside the plugin's three core tools, which are web search, fetch, and the web agent.